**When the shell step or the included file fails**

A data engineer wrote a Claude Code slash command that runs a shell step and pulls in a file, and neither part works. The command-development skill in the plugin-dev plugin (anthropics/claude-plugins-official) treats these as two separate problems.

For failing bash execution, meaning inline steps such as ``!`git diff --name-only` ``, the skill says to check that `allowed-tools` includes Bash, verify the command syntax in backticks, test the command in a terminal first, and check for required permissions.

For failing file references, which use `@` to include file contents as in `@package.json`, it says to verify the `@` syntax, check that the file path is valid, ensure the Read tool is allowed, and use absolute or project-relative paths.

His command uses both features, so its frontmatter should allow both tools, as this line does:

```yaml
allowed-tools: Read, Bash(git:*)
```